**Both of our organizations show "Custom tier." Are they on the same tier?**

*We have two Google Cloud projects on Claude Models on Google Cloud (Anthropic managed), staging and production, each with its own Anthropic organization. The badges match, so I was going to assume the limits match.*

The badge can't support that assumption. On the Claude Console's Rate limits page, it reads **Custom tier** for every organization on Claude Models on Google Cloud (Anthropic managed), whatever its usage tier actually is.

Compare the real values instead. Check each organization's rate limits at `platform.claude.com/spending/rate-limits` or read them with the Rate Limits API. For the monthly spend cap that comes with the Start, Build, and Scale tiers, look at `platform.claude.com/spending/spend-limits`.